# Side by side: the reference implementation and a custom desktop

Claude's computer use tool is a client toolset: Claude asks for actions such as clicks and screenshots, and software that you operate carries them out. There are two ways to obtain that software.

| | Reference implementation | Custom environment |
| --- | --- | --- |
| Origin | Anthropic's project at `github.com/anthropics/claude-quickstarts/tree/main/computer-use-demo` | Built by your team |
| Purpose | Getting started | Fitting your own needs |
| Components | All of those needed for Claude to use a computer are included | You supply four |

## The four parts of a custom build

1. A virtualized or containerized environment that suits computer use.
2. Code that implements the tool's actions.
3. An agent loop, meaning the program that calls the Claude API and runs each `tool_use` result through the code in part 2.
4. An API or UI where a user's input starts the loop.

## What part 2 looks like in detail

Each action needs the right kind of answer. With `computer_toolset_20260801`, `screenshot` returns an image, while `cursor_position` arrives with an empty input and expects text:

```json
{
  "type": "tool_use",
  "id": "toolu_01Ekh3vqB6yTs2mNc4Rw8pLd",
  "name": "cursor_position",
  "toolset_name": "computer",
  "input": {}
}
```

The handler replies with a short string that gives the pointer's location in screenshot pixels, for example `X=512, Y=384`.

## Going beyond mouse and keyboard

A request is not limited to the computer use entry. The bash tool, the text editor tool and custom tool definitions that you write are added by placing them in the same `tools` array. A custom tool can share a name with a computer member, so the loop should dispatch on the pair of `toolset_name` and `name`.